A logistics startup's lead engineer, Henrik, has to choose how to spend the next sprint. His team's prompt for the Claude API summarises delivery complaints, and so far people have checked it by trying a few messages whenever they remember. He wants to be sure of it before a large customer signs on.

The method that suits this goal is an evaluation pipeline: automated testing that gives the prompt a score. The team runs the prompt through the pipeline, reads the objective metrics it produces, changes the prompt, and scores it again.

Henrik should plan for the tradeoff. This approach requires more work and more cost than testing once or a few times by hand. In return, it gives much more confidence in the prompt's reliability, which is the thing he set out to get.